Which open requests justify waiting? A city tree-survey team hosts its agent's sandbox on municipal servers, and the developer wants an alarm for stalls that does not fire while an arborist is merely slow to approve a step.

In a self-hosted Claude Managed Agents session, a `session.status_idle` event with `stop_reason.type` `requires_action` is an ordinary wait when one of these calls is unanswered:

- an `agent.tool_use` with `evaluated_permission === 'ask'`
- an `agent.mcp_tool_use` with `evaluated_permission === 'ask'`
- an `agent.custom_tool_use`

The client can record the ID of each such event and clear it after responding. If the idle arrives with none of them outstanding, the worker failed its claimed work item, typically on a memory-store mount error. A loop that does `continue` there would wait forever, so the alarm should fire. The team then fixes the worker host and sends `user.interrupt` to re-queue the work.